The operations lead at an architecture firm has a question before launch: can the software developers get the coding tool while the marketing team gets only chat and a few linked apps? On Claude Enterprise, that decision belongs to the admins. They define groups, roles, and capabilities, and those definitions govern exactly which people can use which products and which connectors. The products in Claude Enterprise include Chat, Claude Cowork, and Claude Code, and connectors link Claude to services such as Gmail, Google Drive, and Slack. The operations lead would therefore have an admin set up groups, roles, and capabilities that match how the firm divides its work. This is part of the plan's identity and access controls, alongside role-based access control.